Variables such as `percent_mito` and `n_genes` are continuous, while `donor` and `technology` are categorical, and scvi-tools registers the two groups under separate arguments. The first pair is written `continuous_covariate_keys=["percent_mito", "n_genes"]` and the second `categorical_covariate_keys=["donor", "technology"]`. Both arguments belong to `scvi.model.SCVI.setup_anndata`, as shown in the data preparation reference of the scvi-tools skill in Anthropic's Bio-Research plugin.